# How to Find the Right Call for an API Connector in the Zoom CRC API

These steps follow the Conference Room Connector (CRC) reference file, `crc.md`, in the partner-built Zoom plugin of Anthropic's knowledge-work-plugins repository. They cover the seven operations under the Api Connector tag.

**1. Start from the base URL.** The paths below are relative to `https://api.zoom.us/v2`. The canonical definition of the endpoints is the OpenAPI JSON at https://developers.zoom.us/api-hub/crc/methods/endpoints.json.

**2. Check the scopes before writing code.** Scope names are defined separately for each operation and are frequently granular. The plugin's advice is to look up the exact scopes on the Zoom API Hub page for the operation before implementing it.

**3. Use the collection path to list or create.**

```
GET  /crc/api_connectors    GetListAPIConnectors
POST /crc/api_connectors    CreateAPIConnector
```

**4. Add the connector ID to work with one connector.** The same path serves reading, updating and deleting, and the HTTP method selects the action.

```
GET    /crc/api_connectors/{connectorId}    GetAPIConnector
PATCH  /crc/api_connectors/{connectorId}    UpdateAPIConnector
DELETE /crc/api_connectors/{connectorId}    DeleteAPIConnector
```

**5. Append `/private_key` to reach the connector's private key.** The key has its own path beneath the connector, with one operation to get it and one to update it.

```
GET   /crc/api_connectors/{connectorId}/private_key    GetanAPIConnector'sprivatekey
PATCH /crc/api_connectors/{connectorId}/private_key    UpdateAPIConnectorPrivateKey
```

The name after each path is the operation ID. The ID for getting the private key, `GetanAPIConnector'sprivatekey`, contains an apostrophe, which is part of the identifier as listed. Two collection operations, three single-connector operations and two private key operations make up the tag's total of seven.